`stop_reason: "schema_enforcement_failed"`, returned by Claude Opus 5.6 and Claude Sonnet 5.6 when structured output never matches its JSON schema, can be followed by a resend, and the second attempt can succeed. On a message thread, the request is resent as a new thread. Server tools can run again during the resend. If the Claude API reports the failure a second time, check that the prompt and the schema ask for the same keys and values.